# Questions and Answers: HIPAA, Retention, and Claude

**Which Anthropic products have a HIPAA-ready option?**
Two products have one. The Claude Platform is where developers access the Claude API to build products and agents, and Claude Enterprise is the plan that gives an organization's employees access to Claude. Anthropic says HIPAA-ready options exist for both.

**Must a healthcare customer on the Claude Platform adopt Zero Data Retention before signing a BAA?**
No. Healthcare customers can sign a BAA (Business Associate Agreement) for the Claude Platform without any Zero Data Retention requirement.

**Which Messages API features are HIPAA-ready?**
The Messages API is one of the Claude Platform's building blocks for integrating Claude. Anthropic names three features that its HIPAA-ready set includes: structured outputs, web search, and prompt caching. Anthropic adds that the coverage is expanding over time.

**What data controls does Claude Enterprise list?**
Anthropic lists three data controls for Claude Enterprise: US-only inference, encryption keys managed by the customer, and custom data retention. It notes that data retention controls are currently available on Claude Enterprise only.

**Does Anthropic train its models on these customers' inputs and outputs?**
Anthropic states that inputs and outputs are not used to train its models by default, and it directs customers to its Trust Center to review data practices.